**Q: Is the MCP connector generally available anywhere yet, or still beta? Our team builds on Microsoft Foundry, and a sister team is on Google Cloud.**

It is beta on every platform that offers it, and both teams are covered. The MCP connector, which lets Claude's Messages API connect to remote Model Context Protocol (MCP) servers with no separate MCP client, is listed for four platforms:

| Platform | Status |
| --- | --- |
| Claude API | beta |
| Claude Platform on AWS | beta |
| Claude Models on Google Cloud (Anthropic managed) | beta |
| Microsoft Foundry | beta |

The Google Cloud entry is specifically the Anthropic managed offering, so the sister team should confirm that this is the one they use.